# Glossary: Memory Terms for Self-Hosted Managed Agents Workers

These entries cover the vocabulary of memory stores in Claude Managed Agents (beta on the Claude API, header `managed-agents-2026-04-01`) when sessions run on infrastructure that you host.

**Memory store.** A collection of memories that you attach to a session. The store holds the lasting copy of each memory, and the sandbox holds only a working copy. That is why a setup with one sandbox per session can skip bind-mounting memory directories to the host. Its image still has to offer a writable `/mnt/memory`.

**`resources`.** The list in which you name memory stores when you create a session. The C# and Go SDKs spell it `Resources`. One session takes up to 8 memory stores, and you fill the list the same way whether the environment is self-hosted or cloud.

**Materialize.** To download each attached store into the sandbox and sync the agent's edits back to it. Anthropic's infrastructure performs this job for cloud environments. On a self-hosted environment it falls to your worker.

**Worker.** The process that you run to claim sessions. To mount memory stores, it has to be the `ant` CLI at 1.33.0 or later, or `EnvironmentWorker` from the Python, TypeScript, or Go SDK.

**`mount_path`.** The directory where one store appears, such as `/mnt/memory/user-preferences`. Java and PHP write it `mountPath`, while C# and Go write `MountPath`. The worker makes this directory on claiming a session and takes it away on finishing with that session. You never create it by hand, since the worker fails the work item when something already occupies the path.